**First time running a version bump on our self-hosted Claude Managed Agents cluster. Agents reach MCP servers through per-agent tokens. How do I learn whether the new version changes that, and what do I do if so?**

Those tokens come from workload authorization grants, a beta feature: your server signs a short-lived JWT that identifies the agent and trades it at the authorization server that protects the MCP server.

Before you upgrade, open the new release's `CHANGELOG.md` and look for changes to grants. Then tell the administrator of each authorization server about what you found. With three authorization servers in use, for example, the administrator of every one of the three gets told.